While writing a code-editor plugin that launches local tool servers, Dmitri starts from a general-purpose JSON-RPC library. It can emit calls, one-way messages and replies, and he wonders which of them his plugin is supposed to send to the child process.

His plugin acts as a Model Context Protocol (MCP) client on the stdio transport, where the server runs as a subprocess and reads from its standard input. In specification version 2026-07-28, only two kinds of message travel from client to server: JSON-RPC requests and JSON-RPC notifications. Both are written to the server's `stdin`, one message per line. The client MUST NOT write JSON-RPC responses.

Dmitri can leave the library's reply-sending path unconnected. Nothing arrives that would need it, because a stdio server in this version is not allowed to write JSON-RPC requests to `stdout`.